The Owner of an Enterprise organization in Claude gets a request from the facilities staff, who want a shared supply tracker that they and Claude can edit in the same cells. The organization has a HIPAA-ready configuration, and the Owner needs to know whether the request can be met.

For now it can't. Claude Sheets, the spreadsheet built into Claude, is a beta product and isn't yet available to organizations with HIPAA-ready configurations. Being on an eligible plan (Pro, Max, Ultra, Team, or Enterprise) doesn't remove that limit.

In Team and Enterprise organizations without that configuration, Owners and Primary Owners turn Claude Sheets on or off in Organization settings > Artifacts, under Templates. Artifacts must also be on. The default is on for Team plans and off for Enterprise plans.